Dmitri trains new testers at a consultancy whose clients use Qase. He is preparing a one-page handout on a Claude plugin the team has adopted, and he needs the exact name of each kind of analysis it ships with.

The Quality Supervisor plugin's Claude marketplace listing names eight analysis components:

- `analyzing-change-impact`
- `analyzing-test-coverage`
- `analyzing-test-flakiness`
- `assessing-release-readiness`
- `linking-test-cases`
- `prioritizing-automation-candidates`
- `reporting-quality-pulse`
- `triaging-test-failures`

Each name points to one job. Three of them analyze something (a branch's changes, test coverage, flaky tests), and the other five assess a release, link automated tests to Qase cases, rank manual cases for automation, build a report card, and triage the failures of a run. Dmitri copies the names exactly and adds a line beside each.